**Design note: who may write, read and delete EFS retained data**

The Terraform setup for a customer-held Amazon S3 bucket under Claude Platform's Enterprise Frontier Safeguards (EFS) splits Anthropic's access to retained data across five IAM roles: ingest, read, maintenance, media-erasure and verify. Each is called `anthropic-efs-<role_digest>-<role>`, with `role_digest` being 20 characters specific to the bucket.

Assuming a role takes several matches at once. The caller must be one of Anthropic's `anthropic-storage-broker-*` roles within Anthropic's AWS organization. It must present the expected `sts:ExternalId` and a `sts:SourceIdentity` from that role's allowed list. A second trust statement permits `sts:SetSourceIdentity` for the same list.

**Ingest** (`anthropic-ingest`) writes. Its S3 actions are `s3:PutObject`, `s3:AbortMultipartUpload` and `s3:ListMultipartUploadParts` on `slab/`, `media/` and the same folders under `safeguards-data/`. It may call `kms:GenerateDataKey` and `kms:Decrypt` on the bucket's key only by way of S3, enforced by `kms:ViaService`.

**Read** (`anthropic-read`) can neither write nor delete. It gets `s3:GetObject` and `s3:GetObjectVersion` on `slab/`, `media/`, `slab-manifest/` and their `safeguards-data/` copies. `s3:ListBucket` and `s3:ListBucketVersions` are limited to those prefixes, and `kms:Decrypt` works only through S3.

**Maintenance** (`anthropic-maintenance`) reads, writes and soft-deletes across the same six prefixes as the read role. Soft deletion means `s3:DeleteObject`; the role lacks `s3:DeleteObjectVersion` and never removes a version. It also reads inventory reports and bucket configuration, and uses the key through S3.

Above the roles sits the bucket policy. `NobodyHardDeletesSlabVersions` denies `s3:DeleteObjectVersion` to all principals under `slab/` and `safeguards-data/slab/`. Lifecycle rules are unaffected and still remove versions there.